**How dreams are billed in Claude Managed Agents**

A dream in Claude Managed Agents is an asynchronous job that reads an existing memory store together with past session transcripts and writes a new, reorganized memory store. The feature is in research preview on select models and is offered through the Managed Agents API on the Claude API.

A dream is charged by tokens. The standard API token rates of the model chosen for the dream apply, so the `model` value passed at creation decides which rates are used. A dream created with `claude-opus-5-6` is billed at the standard Claude Opus 5.6 rates.

The dream resource carries its own accounting. Its `usage` field, spelled `Usage` in the C# and Go SDKs, reports the exact token totals. In the Python SDK, where `client` is the API client and `dream` is a dream created earlier, the input count can be read like this:

```python
dream = client.beta.dreams.retrieve(dream.id)
print(dream.usage.input_tokens)
```

What drives those totals is the transcript material. Cost grows roughly linearly with two quantities: how many input sessions the dream receives and how long those sessions are. Doubling the number of similar-length sessions should therefore roughly double the cost, and a handful of very long transcripts can weigh as much as many short ones.

That relationship suggests an order of work. Run a first dream over a small batch of sessions, review the output memory store, and increase the batch once the quality of the curation is satisfactory.